**Letting Terraform write a Claude Tag channel's resource block**

Nobody has to copy an existing Slack channel's Claude Tag settings into HCL by hand. Once an `import` block targets an `anthropic_beta_claude_tag_slack_channel` address (beta, Claude Enterprise only), Terraform can produce the resource block from what is stored. The remaining work is to read through the result and run `terraform apply`, after which the `import` block can go. The generating step is a plan with the `-generate-config-out` flag:

```bash
terraform plan -generate-config-out=channel.tf
```